The reviewer agent gets created before the planner in the road trip planner quickstart for Claude Managed Agents, and the planner ends up pinned to the reviewer's version. The order follows from the roster in `agents/roadtrip-planner.md`, which names the file `agents/plan-reviewer.md`. Each of those files holds configuration in its frontmatter and the system prompt in its prose. Together with `environments/roadtrip-planner.yaml` and `vaults/roadtrip-planner.yaml`, they are the four files on which the `setup.sh` script runs `ant apply`.